A team lead is planning to move her company's video bot to a newer release of Zoom's Linux library and asks what to review first. The video-sdk/linux skill in the partner-built Zoom plugin (anthropics/knowledge-work-plugins) gives a specific warning for the Zoom Video SDK for Linux. `IZoomVideoSDKDelegate`, the interface that the bot's event-handling class derives from, changes between SDK versions. New callbacks are added, old ones may be removed, and method signatures may change. This matters because the class has to implement every pure virtual method in the interface, so a class written for one version may no longer match the next. The skill's instruction is: "ALWAYS check `zoom_video_sdk_delegate_interface.h` when upgrading SDK versions". Her upgrade plan therefore begins by opening that header in the new SDK and comparing it with the team's delegate class.